**Q: We'd like one workspace per team on Claude Models on Google Cloud (Anthropic managed). Are we stuck with the default one in Terraform?**

No. The `workspace_id` argument of the Anthropic Terraform provider can point at the Default Workspace or at another workspace that you create. There are two ways to create one: in the Claude Console, or with the `anthropic_workspace` resource.

If you take the Terraform route, put `anthropic_workspace` in a separate configuration from the one that uses the workspace. That resource acts on your whole organization, so the account applying it needs the IAM role `roles/claude.admin`. After the workspace exists, find its ID and set it as `workspace_id` in the team's provider block, next to `platform = "google_cloud"` and `google_cloud_project`.